A finance specialist named Greta tries to check her agency's Claude for Government costs by working backward from the token totals on the Analytics page. Her hand-calculated figure keeps landing below the estimated spend shown next to them, and she is ready to report an error.

The gap comes from what each number includes. On the Analytics page, estimated spend includes input that was stored or reused through prompt caching. The input tokens figure does not include that input. Token counts alone therefore understate cost, and a calculation built on them leaves out part of what was spent.

For cost reporting, Greta should use the estimated spend figure, which appears below the **Usage** divider in the **Self-managed tiers** view for the selected time window. The **Anthropic-managed tiers** view does not show spend figures.